The webinar "How Lovable scales with Claude", from Anthropic and Lovable, draws on two kinds of material: live coding demonstrations and detailed insights on customer usage and adoption. Anthropic's page says that through these, viewers will see concrete performance benchmarks and learn actionable strategies for implementing Claude in their own development workflows. The session is offered on demand.